In a delete response from the Claude Tag API, `bundle_credential_id` carries the ID of the Claude Tag Bundle credential that was just removed. Some SDKs use their own spelling. Java calls it `bundleCredentialId`, PHP calls it `bundleCredentialID`, and both C# and Go call it `BundleCredentialID`. Python code reads it under the original name, as in `deleted.bundle_credential_id`, where `deleted` is the result of the delete call. The Claude Tag API is in beta and available to Claude Enterprise organizations only.